A product security engineer holds a long inventory of code reachable early and must tell developers which entries are actually wrong. The Early Reachability Audit in the Claude Security plugin for Claude Code defines findings as the subset where early reachability is wrong.

Three kinds qualify. First come items classified unintended-early on any boundary (authentication, interaction or protocol state). Second are state-ordering gaps, where input is processed before the transition supposed to gate it. Third are boundary bookkeeping defects, such as a mechanism that authenticates without recording the crossing, or state shared across connections before identity. A defect fitting no named shape is recorded under its own description, never forced into one. If a developer objects that an attacker could cheaply complete the transition anyway, the audit's position is that this makes a gap more reachable, not less of a gap.